Anthropic's dcf-model skill, in the model-builder plugin of the financial-services repository, shapes projected revenue growth over time. Years 1-2 carry higher growth, reflecting near-term visibility. Years 3-4 moderate gradually toward the industry average, and from year 5 onward growth approaches the terminal growth rate. The skill also has Claude model three scenarios for the discounted cash flow valuation: a conservative Bear case, a most-likely Base case and an optimistic Bull case. Its example growth ranges for these are 8-12%, 12-16% and 16-20% respectively.